**A 400 partway through paging user preferences**

Changing or dropping a filter between pages produces 400 Bad Request when you page through members' saved Claude instructions. If the first call used `include_unset=true` or a set of `user_ids[]`, every later call needs those identical values, along with the untouched `next_page` token sent as `page`. The page size cap is 20 unless you set `limit`, which goes no higher than 100. These rules govern the Claude Compliance API `user_preferences` endpoint, which is in beta and serves Claude Enterprise organizations only.